The `offset` and `limit` arguments of the `Read` tool in `claude mcp serve`, Claude Code's MCP server mode, let a client read the tail of a background command's output file at any size:

1. Call `Read` with the file's path as `file_path`, and `offset` and `limit` both set to `1`. Take `totalLines` from the result.
2. Call `Read` again with `offset` equal to `totalLines` minus nine and `limit` set to `10`.
3. Search those last ten lines for the fixed string you appended with `echo`, as in `npm test; echo DONE`.